# Firestore Native: A Briefing on the Claude Plugin Listing

Firestore Native is a plugin for working with Firestore databases. It appears in the plugin marketplace on claude.com, the part of the site that presents plugins for Claude, and its listing is at `https://claude.com/marketplace/plugins/firestore-native`.

**Stated purpose.** The listing describes the plugin in one sentence: "Connect and interact with Firestore databases, collections, and documents." That sentence names two actions, connecting and interacting, and three things those actions apply to:

- Firestore databases
- Firestore collections
- Firestore documents

**Verification label.** The marketplace shows the mark "Anthropic verified" on the Firestore Native listing, next to the plugin's name and description.

**Install count.** The listing displays a number of installs for the plugin. It showed 409 when the page was recorded, so that figure describes one moment and is not a fixed property of the plugin.

**Name and address.** The display name is written as two capitalized words, Firestore Native. In the listing's web address the same name appears in lowercase with a hyphen, as `firestore-native`, under the path `/marketplace/plugins/`.